**Q: Cleaned up some old uploads yesterday, and now my Claude requests about our manual return 404. Related?**

Very likely. A Claude API request that names the file ID of a file deleted from the Files API fails with a 404 error. The file ID is the short identifier your request sends in place of the file, so check whether the ID in your request belongs to one of the files you removed.

A deleted file can't be recovered. If the manual is gone, upload it again, save the new file ID, and switch your requests to that ID. If you had already uploaded a newer version, point your requests at its ID. For future replacements, delete the old file only after your requests have switched.